While designing a database for a school network's tutoring app, a developer adds one row labeled "latest verified checkpoint." The network has a parent organization on Claude Platform and a child organization for each campus, and since one key reads everything, he assumes there is one combined history.

That design is wrong for the Access Transparency transparency log, the beta, append-only signed record of Access Transparency events that eligible customers read through the Compliance API. Every child organization has a log of its own, an origin of its own, and a saved checkpoint of its own, even when a parent-organization key reads them all by passing `organization_id`.

The origin is the log's fixed name, `axt.anthropic.com/<your organization UUID>`, so it differs by campus. A checkpoint is a signed statement committing to every entry so far in one log. His table needs a row per campus, holding that campus's origin and saved checkpoint.